Threshold compaction carries two different data handling statuses. Under zero data retention (ZDR) it is eligible, though restrictions apply to Covered Models. Under HIPAA it is not eligible. The feature itself is the Claude Platform beta in which the Messages API replaces older conversation content with a summary after input tokens reach a configured trigger.